Letting federated tokens act in a non-default workspace of an Anthropic organization requires making their service account, the non-human identity in Workload Identity Federation, an explicit member there. The Admin API handles these memberships with three HTTP methods and an `org:admin` bearer token. `GET` and `POST` go to `/v1/organizations/service_accounts/{service_account_id}/workspaces`. Removal with `DELETE` appends the workspace ID, giving `/v1/organizations/service_accounts/{service_account_id}/workspaces/{workspace_id}`.